Four things must be in place before the first cell runs: a virtual environment, installed dependencies, the right kernel and an API key. From `claude-cookbooks/skills`, create the environment with `python -m venv venv`, then activate it using `source venv/bin/activate` on macOS/Linux or `venv\Scripts\activate` on Windows. With it active, install packages and copy the settings file:

```bash
pip install -r requirements.txt
cp .env.example .env
```

Put your `ANTHROPIC_API_KEY` in `.env`, and point VSCode or Jupyter at the venv's kernel. These steps prepare the Claude Cookbook's Python notebook on Claude Skills, published October 14, 2025.